Intelligence systems that "embed into your existing workflows, learn from your decisions, and get smarter with every business cycle" are what one firm in the Claude Marketplace's service partner directory says it builds. That description comes from A.Team, which is listed among the partners at the Select tier.